**Case study: two edits between rounds, one alarm**

A developer was tuning a ticket-classification app with `/claude-api hillclimb`. The grader file was listed in `_state.json.harness_paths`, the list of harness files that the eval scaffold's runner watches. Two things changed during the week.

**Tuesday: a patched package.** While debugging, the developer edited a package inside `node_modules/` and forgot about it. Round 4 went ahead normally. `v4/change.*` was written before launch, `v4/progress.txt` tracked the runner's progress line during the run, and `v4/results.jsonl` and `v4/summary.json` passed their checks afterward. No warning appeared.

**Wednesday: a grader edit.** The analyzer subagent proposed a change, and round 5 applied it to the grader file. The next eval run stopped and waited for the developer's approval. It would have stopped in the same way had the grader been touched by accident.

**Why the outcomes differed.** The runner's harness-integrity gate hashes three things: the runner's own file, any lockfile next to it or in the directory it is run from, and the files named in `harness_paths`. The grader was in that set. `node_modules/` is not, and neither are interpreter versions, SDK versions or unlisted files. The gate is a change detector for what it hashes and nothing more.

**Why Tuesday's edit mattered.** The developer had allowed the runner command for the session. Whatever that command executes runs under the user's standing approval, and the patched package was part of what it executed. Pinning the runner's dependencies is the guard here: keep a lockfile and install with `npm ci`.